Amara's newsletter agent fetches articles and sends emails. She likes that fetches start while the reply is still streaming, but she wants to read the full reply before any email goes out. Her Anthropic Python SDK tool runner (`client.beta.messages.tool_runner()`) uses `run_tools_eagerly=True` and `stream=True`, so each tool runs once its call is written. To hold one back, she passes the call to `runner.defer_tool_call()` when she sees it in the stream. At that moment it has not run, and it stays held until her loop body ends.

```py
for stream in runner:
    for event in stream:
        if event.type == "content_block_start" and event.content_block.type == "tool_use":
            if event.content_block.name == "send_email":
                runner.defer_tool_call(event.content_block)

    held = runner.deferred_tool_calls
```

`runner.deferred_tool_calls` lists the held calls. Amara reads it after the stream ends, outside the inner loop.